`build-report-lite.mjs` is the eval report builder that most projects using the Claude API skill end up running. Extraction of the skill always includes it, under `shared/evals/report/`. The full viewer, `build-report.mjs`, is left out of extraction along with its `lib/` directory, so it is usually absent from disk. The lite script turns the results of a Claude app eval into a single static `report.html`.